**Which file do I edit to configure self-hosted Claude Managed Agents? We use Compose locally and Kubernetes elsewhere.**

The server always reads its settings from one YAML file, but where you edit it depends on the deployment method.

With Docker Compose, edit `compose.config.yaml`. You'll find it next to `docker-compose.yml` in the extracted release archive.

With Kubernetes, the settings file is supplied as a Helm value: it is the `server.config` value of the server Helm chart, and you change it in your values file.

So your local stack is configured through `compose.config.yaml`, and your cluster through `server.config`. Keep credentials out of both, since the server gets those from environment variables or from the identity your cloud attaches to the host.